**The `anthropic-version` header on Remove RBAC Group Member**

`anthropic-version` is an optional string header accepted by the Claude API's beta Remove RBAC Group Member endpoint, which removes a User from an RBAC Group. This request sets it to `2026-10-21`:

```bash
curl https://api.anthropic.com/v1/organizations/rbac_groups/$RBAC_GROUP_ID/members/$USER_ID \
    -X DELETE \
    -H 'anthropic-version: 2026-10-21' \
    -H "Authorization: Bearer $ANTHROPIC_API_KEY"
```

The endpoint is available to Claude Enterprise organizations only and cannot modify groups of source type `"scim"`, which an identity provider provisions.